Priya runs a cell biology bench and has perhaps one free afternoon a month. She has tried Claude a few times but wants something more organized than trial and error, and she cannot commit to a semester-long class.

AI Fluency for Scientists, a Claude Academy course currently in beta, fits that schedule. It is a structured program on approaching your work in an AI-fluent way. The course has 40 lessons and takes about 3 hours in total. Each lesson runs 2 to 7 minutes, so Priya can finish one while a centrifuge spins. Most lessons are hands-on exercises done in Claude.

If she wants a credential for her annual review, she should know that this course does not award a completion badge.